**Caching git data per session with Python in Claude Code's status line**

To avoid slow git calls on every refresh, a Python status line script for Claude Code stores results in a temp file that belongs to one session. It parses stdin into `data`, takes `session_id = data['session_id']`, and builds the path with `os.path.join(tempfile.gettempdir(), f"statusline-git-cache-{session_id}")`, saved as `CACHE_FILE`. A refresh is due when `not os.path.exists(CACHE_FILE)` holds, or when `time.time() - os.path.getmtime(CACHE_FILE) > CACHE_MAX_AGE`, where `CACHE_MAX_AGE` is 5 seconds. Those two checks make up the script's `cache_is_stale()` function.